HTTP 204 is the status code to expect after deleting a Claude Managed Agents (beta) environment, so a client that makes raw HTTP calls should check for 204 on this request. The deletion is performed by sending the `DELETE` method to `/v1/environments/{environment_id}`, with the target environment's ID in the path. In the Managed Agents API this operation is named DeleteEnvironment.